`tab_id` is the identifier Claude uses to address a tab in the Claude API's browser use tool (`browser_toolset_20260801`), and your application assigns it. Any stable string works as the value: the page identifier from your automation library is one option, and a counter of your own is another. One restriction governs reuse. As long as a tab with a given `tab_id` is still listed as open in an earlier result, that value must not be given to another tab.